**Q: My understanding is that even after a rollup rule passes the tres-rollup-review check, the TRES Finance server still gets the last word. Correct?**

Correct. The tres-rollup-rules skill in the TRES Finance plugin for Claude Code runs candidate rollup rules (rules that consolidate repetitive sub-transactions) through the tres-rollup-review skill as a quality gate, but it calls the server "the final authority." The `createSubTransactionRollupRules` mutation re-checks matching transactions and overlaps and returns what it finds as `validationIssues`, although the review gate should already have caught them.

The server enforces its own validation rules too. A rule's `startDate` must be before its `endDate`, and a rule is rejected if one with the same `rule` JSON already exists for the organization.